Fresh-run means are averages over new eval runs of the chosen configuration, and they are the figures to report as savings from an eval-driven Claude cost search. The favorable end of a spread should never be quoted. In a measured program, the winner's cost read -46% versus the same model's high effort setting and -43% versus the old-model baseline on fresh-run means. Its single cheapest selection pass read -50% and -48% on those comparisons.